**Querying Office agents compaction events independently**

Filtering conversation auto-summarizations by Office app, platform or session needs no lookup on the root span in Office agents traces exported to a custom OpenTelemetry collector. Copies of `session.id`, `agent.surface`, `agent.vendor`, `office.platform` and `office.version` sit directly on the `agent.compaction` span. So do `user.email` and `user.bucket`, but those two depend on a Claude account sign-in, as in a Claude Enterprise organization. Direct-provider deployments (Bedrock, Vertex AI, gateway) have no such sign-in, and their compaction spans contain neither key.